Whether to accept lower-confidence legal sources is a lawyer's decision in Anthropic's privacy-legal plugin. So when the configured research tool turns up little or nothing about a jurisdiction's deadlines, exemptions or rights, Claude's instruction is to report the results, halt, and ask before drawing on model knowledge or the web. The user may widen the query, switch research tools, flag the point as unverified and stop, or run a web search whose results are tagged `[web search — verify]` and should be checked against a primary source. The dsar-response skill calls this rule "No silent supplement."